**[Anthropic] 2026 NIST 800-171r3 Attestation Letter**

The "[Anthropic] 2026 NIST 800-171r3 Attestation Letter" is a third-party attestation against NIST SP 800-171r3 that covers Claude Enterprise. Anthropic makes it available under a non-disclosure agreement (NDA). The letter has stated limits: it is not a government authorization, and it is not a CMMC certification. For that reason, each customer determines for itself whether the attestation is suitable. Claude Enterprise itself is not FedRAMP authorized.